# Troubleshooting Claude Code: Slow Scripted Starts and Unreachable Folders

## Symptom: `claude -p` is slow to begin working

**Where it appears.** In non-interactive runs of Claude Code, whether launched from the command line with `claude -p` or through the TypeScript or Python SDK.

**Likely cause.** The default startup includes a search of the local environment for `CLAUDE.md` files, settings and MCPs, the Model Context Protocol servers that link Claude to tools such as Slack.

**Fix.** Request bare mode with the `--bare` flag, which brings roughly 10× faster startup than the default. A complete command:

```
claude -p "summarize this codebase" --output-format=stream-json --verbose --bare
```

If the run depends on a particular system prompt, MCP configuration or settings file, supply it with `--system-prompt`, `--mcp-config` or `--settings`.

## Symptom: Claude cannot work on files in a second repository

**Where it appears.** In tasks that cross repositories, such as changing an API in one and updating its client in another.

**Likely cause.** The second folder has not been added, so Claude has neither access nor permissions there.

**Fix.** Add the folder in one of two ways. The `--add-dir` flag does it when launching Claude Code from the command line, and the `/add-dir` command does it from within a session. Either one grants Claude access and permissions to the additional folder.

## If a command is missing

Run `/help` to list what the current session offers. A response of "not available" to a command or flag most likely means an administrator has not enabled it for the workspace.